When a user asks for a yes/no probability, wants a pick among named options, or needs a score on an ordered scale, the answer can be based on current web evidence and backed by the Parallel CLI. In the Parallel plugin for Claude, requests of these three shapes are handled by the skill `parallel-decide`.